**Why is the body considered riskier than headers for secret substitution?**

*A reviewer asked me to make our Claude Managed Agents environment-variable credential header-only. Aren't both going to the same host anyway?*

They go to the same hosts, but the content differs. Request bodies are often assembled from material the agent is working with, which makes the body the broader exposure surface. When body injection is on, a placeholder that ends up in that content gets replaced with the real secret as the request leaves the sandbox.

Most services read an API key from a request header, so the narrower configuration usually does the job:

```json
"injection_location": { "header": true }
```

On create, that leaves `body` as `false`. Enable body substitution when the service reads the key from a form or JSON field, since a header-only credential sends the literal placeholder there.